Announcing a deployment in Slack takes one `require` and one call in an example from Anthropic's plugin-structure skill. The object passed to `SlackClient.notify` has three keys, `channel`, `message` and `metadata`, and the last carries the deployment plan:

```javascript
const { SlackClient } = require('${CLAUDE_PLUGIN_ROOT}/lib/integrations/slack')
await SlackClient.notify({
  channel: '#deployments',
  message: 'Deployment started',
  metadata: deploymentPlan
})
```

`${CLAUDE_PLUGIN_ROOT}` keeps the path portable. PagerDuty is the other destination named for updates by this agent, deployment-orchestrator in the sample `enterprise-devops` plugin.